`/hookify` is the main command of the hookify plugin in Anthropic's claude-plugins-official repository, and it behaves differently depending on whether arguments follow it. With arguments, it creates a rule from those explicit instructions:

```
/hookify Don't use console.log in TypeScript files
```

Without arguments, it analyzes the recent conversation to find behaviors that the user has corrected or been frustrated by:

```
/hookify
```